**The Browser Automation Demo with Claude**

Anthropic's claude-quickstarts GitHub repository contains, in its `browser-use-demo` directory, a project titled Browser Automation Demo with Claude. It is a reference implementation for building browser automation with Claude using Playwright. Through a containerized Streamlit interface, it shows how Claude can be given the ability to navigate websites, interact with DOM elements, extract content and fill forms. The DOM is the structure of elements that makes up a web page. The demo's README states that the project is for learning and development purposes only and is not for production use.

At the center of the demo is a custom browser tool. Four of its capabilities concern reading and changing pages:

- **DOM access** reads the page structure with element references.
- **Navigation control** browses URLs and manages browser history.
- **Form manipulation** sets form input values directly.
- **Text extraction** gets all the text content of a page.

Four more concern locating things and seeing them:

- **Element targeting** interacts with elements through either ref or coordinate parameters.
- **Smart scrolling** moves to a specific element or in a specific direction.
- **Page search** finds and highlights text on a page.
- **Visual capture** takes screenshots and captures zoomed regions.

The two ways of targeting are not presented as equals. A `ref` is an identifier that points to a page element, while a coordinate is a pixel position. The README counts reliability as an advantage of element-based targeting through the `ref` parameter, because it works across different screen sizes and layouts, whereas pixel coordinates break when windows resize.